**Platform Zero Data Retention terms as the gate to the eligibility list**

The **Platform Zero Data Retention terms** control access to Anthropic's eligibility list, which a Claude Platform company can use to check which of its customers ("end customers") qualify for zero data retention (ZDR) on certain models. The list becomes available only once your company has accepted them. Acceptance carries a risk when it happens too soon: end customers who aren't eligible can end up with ZDR. Read the guidance on separating eligible traffic before anyone accepts.